A history graduate student uploads a book as a PDF and asks Claude to explain the argument on page 12. She means the number printed at the bottom of the book's page. The book opens with ten pages of front matter, so her PDF viewer shows that same page as 22.

When pointing Claude to a specific page of an uploaded PDF, the number to give is the one displayed in the PDF viewer. The page numbers printed on the document itself are the wrong reference. She should open the file, scroll to the passage, read the viewer's page counter and ask Claude about page 22.